# Spot the Bug: Three Tool-Change Fragments on Bedrock Mantle (Python)

Mid-conversation tool changes (beta) let an application add or remove Claude's tools between turns through system-role messages. These fragments target Claude Opus 5.6 on Bedrock Mantle and share one declaration:

```python
tools = [
    {"name": "get_weather", "description": "Get weather",
     "input_schema": {"type": "object", "properties": {"city": {"type": "string"}}}},
    {"name": "get_forecast", "description": "Get 5-day forecast",
     "input_schema": {"type": "object", "properties": {"city": {"type": "string"}}},
     "defer_loading": True},
]
```

The list mixes two kinds of tool. `get_weather` is visible, while `get_forecast` is deferred: the request knows it, but it stays out of the model's context until a `tool_addition` surfaces it.

**Fragment A**

```python
{"role": "system", "content": [
    {"type": "tool_addition", "tool": {"type": "tool_reference", "name": "get_tides"}},
]}
```

*Bug:* `get_tides` appears nowhere in `tools`. A reference only points at an existing declaration, so it cannot introduce a new tool. Declare `get_tides` up front, adding `"defer_loading": True` if it should begin hidden.

**Fragment B**

The developer plans to send `inline-tools-2026-09-15` and place the full definition of `get_tides` in the block.

*Bug:* that header does allow additions by value as well as by reference, but Bedrock Mantle, like Vertex, has only `mid-conversation-tool-changes-2026-07-01`, which works by reference alone.

**Fragment C**

```python
messages.append({"role": "system", "content": [
    {"type": "tool_removal", "tool": {"type": "tool_reference", "name": "get_weather"}},
]})
messages.append({"role": "user", "content": "Will it rain on Friday?"})
```

*Bug:* the block is well formed, since removals and additions share the `tool_reference` shape, but its position is wrong. A removal message must end `messages` or stand directly before an assistant message, and here a user message follows it. Appending the user message first and the removal second satisfies the rule.